An esports highlight-writing service runs on Claude Platform on AWS. Its operations lead wants to sign Anthropic's agreement for a no-retention offering to tournament organizers and is looking for the entry point.

The path begins in AWS. The lead signs in to the Claude Console from AWS with the **Admin** role, which this route requires. From there, the lead goes to the Grants or Programs page at https://platform.claude.com/settings/grants and clicks **Open Verification Portal**. The **Platform Zero Data Retention terms** are under **Programs** in that portal, and an admin of the organization that creates the service's user profiles accepts them. Early acceptance can give zero data retention (ZDR) to end customers who aren't eligible, so the lead should first read about separating eligible traffic. If the portal doesn't show the terms, the Anthropic account team is the next stop.